**Handling an early stop in a response with extra blocks**

A Claude API response may stop early, and one part of the thinking feature calls for handling in that situation. The content involved arrives as blocks in the response and can be received through streaming. A developer cannot assume that it will be present with every Claude model, since support is determined model by model. These blocks are called progress updates.